A hook input with `hook_event_name` set to `"StopFailure"` gives a TypeScript Agent SDK callback an `SDKAssistantMessageError` value in `error`. Extra text may be available in `error_details`, and `last_assistant_message` may be set as well, but both strings are optional and should be checked before use. The type that bundles these fields is `StopFailureHookInput`, a member of the `HookInput` union.

```typescript
function reportFailure(input: HookInput) {
  if (input.hook_event_name !== "StopFailure") return;
  console.error(input.error);
  if (input.error_details) console.error(input.error_details);
}
```